**I assumed justifiable reliance and pecuniary loss were enough for negligent misrepresentation in New York. Does the claim-chart skill agree?**

It does not. Those two items come from the baseline that the claim-chart skill in Anthropic's claude-for-legal repository uses for negligent misrepresentation, Restatement (Second) of Torts § 552. For New York, the skill lists a further requirement concerning the relationship between the parties. The claim needs contemporaneous privity, or a relationship "so close as to approach that of privity." The skill cites *Credit Alliance Corp. v. Arthur Andersen & Co.*, 65 N.Y.2d 536 (1985), for that rule. A civil element chart for a New York matter would surface this formulation next to the Restatement baseline.